A new hire on a Team plan has been given a spend limit and had usage credits switched on, and she wants to confirm the setup worked before spending anything. In current Claude Code, `/usage` answers that right away. For anyone with a spend limit, the usage-credits row shows up as soon as usage credits are on and reads 0% until the first usage credits are spent.

If she sees no such row, her Claude Code version may be the reason. Before v2.1.236, `/usage` displayed the usage-credits row only on Pro, Max, and Ultra plans, so a Team or Enterprise user never saw it. On those older versions, a row with a spend limit also stayed hidden until something had been spent.